For an A/B report, the developer of a bedtime-story app records the model name from the first event of each streamed reply. A few stories in the report turn out to be credited to a model that never finished them.

The app uses server-side fallback, a Claude API beta (header `server-side-fallback-2026-07-01`) that retries a refused request on another model. When the switch happens partway through a stream, the `message_start` event has already gone out, and it named the model that the request asked for.

The model that answered appears later, in a `fallback` block. The value to read is `to.model` on the last such block in the stream. The developer changes the logger to note the name from `message_start`, overwrite it with `to.model` each time a `fallback` block arrives, and save the value when the stream ends.